**The `Bash(dangerouslyDisableSandbox:true)` ask rule**

`Bash(dangerouslyDisableSandbox:true)`, added as an ask rule in Claude Code, makes Claude Code prompt the user on Bash retries outside the sandbox in auto mode and in `bypassPermissions` mode. `dangerouslyDisableSandbox` is the parameter Claude passes when it retries a command without the sandbox, such as after a sandbox block. In general, whether such a retry shows a prompt is decided by the permission mode and the permission rules.

```text
Bash(dangerouslyDisableSandbox:true)
```